# Questions and Answers on the Zoom Phone API's Scope and Size

The figures here come from the Phone reference in the Zoom plugin for Claude.

**How large is the Zoom Phone API?**
The reference counts 354 endpoint operations on 213 path templates, organized under 47 tags, which are named groups of operations.

**Why are there more operations than paths?**
A single path can accept several HTTP methods. The Alerts tag shows this with 5 operations on two paths: `/phone/alert_settings` takes GET (a list with paging query) and POST (add), and `/phone/alert_settings/{alertSettingId}` takes GET, PATCH and DELETE for one alert setting.

**Which tags are biggest and smallest?**
In descending order: Outbound Calling (24), Users (18), Call Queues (17), Common Areas (17), Shared Line Group (16), Call Logs (15), Auto Receptionists (13) and Sites (12). SMS Consent and Shared Line Appearance have just 1 each.

**Does it go beyond call routing?**
Yes. Alongside routing tags such as IVR, Call Handling, Routing Rules and Group Call Pickup, there are tags for messaging (SMS, SMS Campaign, SMS Consent, Fax), emergencies (Emergency Addresses, Emergency Service Locations) and devices (Phone Devices, Device Line Keys, Firmware Update Rules, Provision Templates), plus Recordings, Voicemails, Reports, Dashboard and Zoom Rooms.

**Where do the endpoint definitions originate?**
The canonical OpenAPI JSON is https://developers.zoom.us/api-hub/phone/methods/endpoints.json. The plugin's methods and paths are generated from the API Hub `paths` object, and the base URL is `https://api.zoom.us/v2`.